Twenty columns of figures fill a corporate development manager's spreadsheet, and his board still cannot tell whether the acquisition target looks expensive. He wonders what to cut. Two principles from the comps-analysis skill in Anthropic's financial-services repository, which teaches Claude to build comparable company analyses, apply to his problem.

The first is "Less is more": the skill holds that 5-10 metrics that matter beat 20 that don't. The second is "Choose metrics for your question," on the grounds that a valuation analysis is not the same as an efficiency analysis. The manager's question concerns price, so he is doing a valuation analysis. He should keep the 5-10 metrics that bear on valuation and drop the rest. The skill has Claude ask "What's the key question?" at the start, with valuation, growth analysis, competitive positioning and efficiency as possible answers.